An endpoint's name, description and signing secret can tie Claude Platform organization webhooks (beta) to one particular key. If your default workspace's customer-managed encryption key encrypts any of them and that key fails, the endpoint might miss every event until the key works again. The loss can include the `external_key.failed` event for that same key, so the webhook might not report the failure that is blocking it.